When only some plugin marketplaces should be fetched in Terraform, a numeric cap sets the most items to retrieve; with no cap, or a cap of 0, everything is fetched. That cap is `max_items`. When extra values must go in the `anthropic-beta` header, a list of strings adds them alongside the provider-level `betas`, and this argument is also called `betas`. Both belong to the Anthropic Terraform provider's `anthropic_beta_plugin_marketplaces` data source. A cap of ten items looks like this:

```hcl
max_items = 10
```